**It's one memory store per session in Claude Managed Agents, right? I'm about to merge our product handbook and per-user notes into a single store.**

Hold off on the merge, because a session can attach up to 8 memory stores (public beta; persistent collections of text files). Separate stores suit memory with different owners or lifecycles, which describes your case. In Python:

```python
session = client.beta.sessions.create(
    agent=agent.id,
    environment_id=environment.id,
    resources=[
        {"type": "memory_store", "memory_store_id": handbook.id, "access": "read_only"},
        {"type": "memory_store", "memory_store_id": user_notes.id, "access": "read_write"},
    ],
)
```

The handbook is shared reference, while each user's notes stay writable. You can also keep one store per end-user, team or project, all sharing a single agent config.